**Q: Do I need to install some plugin or bridge before Claude Code can talk to MCP servers? I assumed it was a separate add-on.**

No add-on is needed for the client side. Claude Code ships with an MCP client built in. MCP stands for Model Context Protocol, and the client is the part of Claude Code that connects to MCP servers. Because it is already there, your job is only to pick or write a server and register it with Claude Code. Each server that you connect expands what Claude Code can do, and choosing servers that fit your own tools is how you customize your development workflow.